**What members can't reach from an unapproved network**

A member of a Claude Enterprise organization who connects from an unapproved IP address can lose access to chats, to projects, to artifacts of every type (Claude Docs among them) and to artifact links that colleagues shared inside the organization. That happens when the organization has IP allowlisting turned on, a feature offered only on Enterprise plans. Sharing beyond the organization works differently: externally shared artifacts aren't held behind the allowlist.